In code review at a parking-payments startup, a draft tries to hand the incidents Slack channel back to the on-call leads. The author added a `removed` block but left the old resource block in place and wrote `destroy = false` directly beside `from`.

Both details need fixing for Claude Tag, whose API (beta, Claude Enterprise organizations only) manages Claude's settings in Slack through Anthropic's Terraform provider. The `removed` block replaces the channel's resource block. It gives the resource address in `from`, and `destroy = false` goes inside a nested `lifecycle` block:

```hcl
removed {
  from = anthropic_beta_claude_tag_slack_channel.incidents

  lifecycle {
    destroy = false
  }
}
```

Running `terraform apply` makes it take effect: Terraform stops managing the channel, and the channel stays in Claude Tag. If `anthropic_beta_claude_tag_bundle_target` resources attach Claude Tag Bundles to the channel, each gets the same replacement before the apply.